# Lab exercise: switch on Claude prompt caching, then break it on purpose

**Goal.** See how prompt caching, which lets a request reuse a stored prefix, responds to changes. You need an existing Claude API integration that holds multi-turn conversations, and Claude Code if you follow path B.

**Step 1: Enable caching by one of two paths.**

*Path A.* Use automatic caching. It places the cache breakpoints, the markers for what gets cached, so you position nothing by hand.

*Path B.* Open the project in Claude Code, which ships with the Claude API skill, and enter this single prompt:

```text
/claude-api add prompt caching to this integration
```

**Step 2: Inspect the result of path B.** Find the explicit breakpoints. For comparison, on the code that Anthropic used for its measurements, the skill marked the system block once and each of the two most recent user turns once.

**Step 3: Record a baseline.** Run a few turns seconds apart and note the cache reads.

**Step 4: Invalidate.** In separate conversations, change one thing midway:

1. the top-level `effort` value,
2. the thinking configuration,
3. the `speed` setting,
4. the structured outputs format.

Each is a known cause of invalidation. Edits to the system prompt or a tool definition are causes as well, but leave them out of this lab if your model runs the prefix check. On such models the edit can fail with a 400 error.

**Step 5: Locate the break.** Compare cache reads with your baseline. Where they fell, use cache diagnostics to find the point at which the new prefix stopped matching the old one.

**Carry forward.** Step 5 is also the production routine: after every cache-invalidating change, look at cache reads first and turn to cache diagnostics if they are down.